Paying double the base input price to write a Claude API prompt cache entry buys one hour of lifetime, whereas paying 1.25 times that price buys five minutes. The cheaper, shorter option is what a request receives by default. A developer selects between the two inside the `cache_control` marker: the bare ephemeral type keeps the 5-minute time to live (TTL), and a `ttl` of `"1h"` requests the longer one. This system block uses the 1-hour lifetime:

```json
"system": [
  {"type": "text", "text": "<large shared prompt>", "cache_control": {"type": "ephemeral", "ttl": "1h"}}
]
```